When reading a cached prefix costs only 0.025x the base input price, losing that prefix is costly by comparison and refreshing it costs almost nothing. Those are the economics of Claude prompt caching on Claude Fable 5.2 and 5.1 and Claude Mythos 5.2 and 5.1. A coding assistant whose user steps away for 12 minutes can either pay 2x at write time for a 1-hour lifetime or keep the default 5-minute lifetime and refresh it. The second option, called a keep-alive, is normally cheaper for gaps of 5 to 60 minutes, unless the breaks routinely last close to an hour.